A Python project that should keep sending Claude API version `2023-06-01` needs to pick its SDK major version with that in mind. Moving to the 2.x line of the client library changes the API version sent to `2026-10-21`. The line that sends the earlier `2023-06-01` value is 1.x of the `anthropic` package, so that is where such a project stays.